**If I approve one email that Claude wants to send through Microsoft 365, am I approving all future ones?**

No, as long as you select **Allow once**. When Claude asks for approval of a change through the Microsoft 365 connector, read the request first. **Allow once** approves that one change, and Claude asks again next time.

Other choices last longer. Selecting **Always allow** for a tool, where you can choose it, lets Claude use that tool without asking until you select **Needs approval** again. In a scheduled task, **Allow for all scheduled runs** lets later runs use the tool without asking. **Allow once** is the option for reviewing each email or file update separately.